`virtualAudioMic` and `externalVideoSource` are session context fields in the Zoom Video SDK for Linux that inject custom media into a session. The first takes a virtual microphone and is paired with `audioOption.connect = true` and `audioOption.mute = false`. The second takes a virtual video source. Both must be assigned before `joinSession(session_context)` is called. Below, `VirtualMic` implements `IZoomVideoSDKVirtualAudioMic` and `VirtualVideo` implements `IZoomVideoSDKVideoSource`.

```cpp
session_context.virtualAudioMic = new VirtualMic();
session_context.audioOption.connect = true;
session_context.audioOption.mute = false;

session_context.externalVideoSource = new VirtualVideo();

video_sdk_obj->joinSession(session_context);
```